# Building tables with the `docx` library

A Word table produced with the `docx` JavaScript library is made of `TableRow` and `TableCell` objects inside a `Table`. The `docx-js.md` tutorial in the resume-generator demo (anthropics/claude-agent-sdk-demos) divides the settings between the table and its cells.

Widths are set in both places for compatibility: a `columnWidths` array on the table and a `width` on each cell, in DXA (1440 = 1 inch). Margins belong at the table level, which gives consistent cell padding without repeating the values in every cell. Borders go the other way and are applied to cells, not to the table. The border styles in the tutorial's quick reference are `SINGLE`, `DOUBLE`, `DASHED` and `DOTTED`. Every cell must contain at least one Paragraph.

For shading, the tutorial allows only `ShadingType.CLEAR`, since `ShadingType.SOLID` gives the cell a black background.

```javascript
const tableBorder = { style: BorderStyle.SINGLE, size: 1, color: "CCCCCC" };
const cellBorders = { top: tableBorder, bottom: tableBorder, left: tableBorder, right: tableBorder };

new TableCell({
  borders: cellBorders,
  width: { size: 4680, type: WidthType.DXA },
  shading: { fill: "D5E8F0", type: ShadingType.CLEAR },
  children: [new Paragraph({
    numbering: { reference: "bullet-list", level: 0 },
    children: [new TextRun("First bullet point")]
  })]
})
```

The cell above holds a bullet, and the ordinary list rules apply to it. The reference `"bullet-list"` points to a numbering configuration on the document whose level uses `format: LevelFormat.BULLET` and `text: "•"`. The string `"bullet"` and typed unicode symbols are both ruled out. Numbered lists draw on formats such as `DECIMAL` (1,2,3), `UPPER_ROMAN` (I,II,III) and `LOWER_LETTER` (a,b,c). Each reference is an independent list: reusing one continues its count, and a new, unique name restarts at 1.